**Q: New to this. How does my MCP server tell a self-hosted Claude Managed Agents deployment which authorization server it works with?**

It publishes RFC 9728 metadata. The deployment gets access tokens by trading workload authorization grants (JWTs that it signs) at an OAuth authorization server, and your metadata names that server.

Serve the metadata at the well-known address, and also at any `resource_metadata` address that your `401` response gives. Neither location can redirect. Two fields need specific values: set `resource` to the URL that agents call, and add the authorization server's exact issuer URL to `authorization_servers`. Copy the issuer URL as is, since the exact value is required.